**From meeting action items to assigned tasks**

Action items from a meeting can become assigned tasks automatically when an AI assistant records the meeting notes as Notes in MeisterTask, a work management platform. Team documentation can likewise stay current, because the assistant is able to read Notes and edit them while work moves forward. MeisterTask's Claude marketplace listing makes both claims, on the condition that the assistant has been authorized through the MeisterTask MCP server.